**Plain-language updates to playbooks and approval thresholds**

To shift a playbook preference or an approval threshold after setup, a user of Anthropic's ip-legal plugin (in the claude-for-legal repository) can simply say so. A sentence like "change my approval threshold to Y" or "update my playbook to prefer X" leads the relevant skill to write the change into the practice profile, the document that records the user's IP positions. This option is described in "Your practice profile learns," the note that Claude is told to give at the end of the cold-start-interview skill.